**What strings do I put in `Name` and `Type` for web search?**

*I found `WebSearchTool20260318Param` in the Anthropic Go SDK and I'm hunting for the right values for its `Name` and `Type` fields.*

You can stop hunting, because neither needs a value from you. On Anthropic-defined tools, `Name` and `Type` are `constant.*` types whose zero value marshals correctly, so an empty `{}` literal is complete:

```go
Tools: []anthropic.ToolUnionParam{
    {OfWebSearchTool20260318: &anthropic.WebSearchTool20260318Param{}},
},
```

The pattern holds across these tools: the struct name carries a version suffix and ends in `Param`, and you wrap it in `ToolUnionParam` through the matching `Of*` field. Tool search is the exception. On `ToolSearchToolRegex20251119Param` and `ToolSearchToolBm25_20251119Param`, `Type` is a string enum that you have to set.